Two agent jobs run at a New York theater ticketing service: an 8 PM sales recap and a 2 AM seat-map cleanup. With the clocks about to change, the developer wonders which one needs attention.

Both are scheduled deployments in Claude Managed Agents (beta header `managed-agents-2026-04-01`), which start sessions from a cron schedule matched against literal wall-clock time. The recap is safe: `"0 20 * * *"` in `America/New_York` fires at 8:00 PM local under both EST and EDT.

The cleanup is exposed. A local time that doesn't exist on the spring-forward day, such as 2 AM, is skipped. A local time that occurs twice on the fall-back day fires twice. Where a missed or duplicate execution is unacceptable, the schedule belongs outside the 1-3 AM local window, or in UTC. This moves the cleanup to 4 AM:

```json
{"type": "cron", "expression": "0 4 * * *", "timezone": "America/New_York"}
```